Update Service Account Workspace Member is an endpoint in the Claude API's beta organization API, and its HTTP method is POST. The path identifies the workspace and then the service account being updated:

```
POST /v1/organizations/workspaces/{workspace_id}/service_accounts/{service_account_id}
```

It needs an OAuth access token with the `org:admin` scope and does not accept Admin API keys. Create Service Account Workspace Member also uses POST, but its path ends at `service_accounts` without the `{service_account_id}` segment.